Someone with a large history in Claude for Government Web may have more data than the import into Claude Desktop can carry. The first remedy is an app update: install Claude Desktop 4.29.0 or later and start the import once more. When that doesn't clear the problem, the next step goes through the organization's administrator, who is able to request help from Anthropic. On screen, this problem appears as "Your export exceeds the import size limit".